**Q: I've maintained a full-page Zoom Meeting SDK web integration for a while and I'm porting it to the embeddable version. How do the API style and event subscriptions differ?**

Both change, as the comparison in the Zoom plugin's Component View skill shows. The full-page mode, Client View, uses callbacks and listens for events with `inMeetingServiceListener()`. The embeddable mode, Component View, has a Promise-based API, so calls such as `client.init()` and `client.join()` are written with `await`. Events in Component View go through the client instance: `on()` subscribes a callback and `off()` unsubscribes it.

```javascript
// Subscribe
client.on('event-name', callback);

// Unsubscribe
client.off('event-name', callback);
```